**Q: Odd one: my helper plugin has `"defaultEnabled": false`, yet it came up enabled right after I installed a different plugin from a Claude Code marketplace. Why?**

Check whether the plugin you installed lists the helper as a dependency. In Claude Code, when a user installs a marketplace plugin and it starts enabled, the marketplace plugins it depends on start enabled too. That holds even for dependencies whose `defaultEnabled` field, which normally controls whether a plugin starts on, is `false`.

Suppose `deploy-tools` has this in its `plugin.json`:

```json
{
  "name": "deploy-tools",
  "dependencies": ["secrets-vault"]
}
```

Installing `deploy-tools` from a marketplace, with it starting enabled, also starts the marketplace plugin `secrets-vault` enabled, whatever that plugin's `defaultEnabled` says.